Three tool names that refer to monitors, `create_monitor`, `monitor_block` and `list_monitors`, appear together with `pending_changes` and `adopt_fetch` in one Claude marketplace listing. They follow query tools such as `run_query` and project tools such as `create_project` in that list. The plugin they belong to is DrugBank, which brings Biopharma OS data into Claude.